A seed supplier's developer has updated the server certificate behind the stock-query assistant in both Kubernetes clusters, but pods from last month are still running. She wants to know how to retire them and how to tell when it's done.

For a Claude Enterprise MCP tunnel on Helm with a supplied server certificate, this is the step that stops serving the old certificate after a renewal from a new certificate authority (CA). In each cluster, run the restart. The commands assume the name `mcp-tunnel`.

```bash
kubectl -n mcp-tunnel rollout restart deployment/mcp-tunnel
```

Then list the gateway pods:

```bash
kubectl -n mcp-tunnel get pods -l app.kubernetes.io/component=gateway
```

The step is complete only when the rollout has ended and this list shows no old pod. Both conditions must hold in every cluster before the tool-call test, which in turn must pass before an Owner revokes the old CA.